**When does a bad tool schema surface in Java: while building the request or after sending it?**

*I'm considering a `Map` field on a tool class and assumed only the Claude API would ever object.*

By default you find out earlier, on your own machine. In the Anthropic Java SDK, the `addTool()` method on the beta `MessageCreateParams` builder derives a JSON schema from the tool class and checks it locally. Anything that the check doesn't allow triggers an `IllegalArgumentException`. A `Map` field is one such case, and the `minimum` keyword is another.

```java
static class TagFile {
    public Map<String, String> tags;
}

// Throws IllegalArgumentException
MessageCreateParams.builder().addTool(TagFile.class);
```

This check resembles the API's supported subset of JSON Schema without matching it exactly. Passing `JsonSchemaLocalValidation.NO` as a second argument leaves the check to the API for that tool.